## The `examplePolicy` URL policy

`examplePolicy` is a sample `BetaURLPolicy` for the Anthropic TypeScript SDK's beta browser toolset (`browser_toolset_20260801`). It refuses whitespace and control characters, since a browser or `trim()` drops them and `' file:'` would otherwise pass. It adds `https://` when no scheme exists, parses with `new URL()` (a parse error also refuses), and allows only `http:` or `https:` on allowed hosts or their subdomains. It is not a production policy: it reads a bare `localhost:3000` as a scheme and refuses it. Production code must parse addresses as a browser does and handle the many spellings of one host or IP address.

```ts
import { ToolError, type BetaURLPolicy } from '@anthropic-ai/sdk/helpers/beta/toolsets';

export function examplePolicy(allowedHosts: string[]): BetaURLPolicy {
  const hosts = allowedHosts.map((entry) => entry.trim().toLowerCase().replace(/\.$/, '')).filter(Boolean);
  return (_ctx, url) => {
    if (/[\s\x00-\x1f\x7f]/.test(url)) {
      throw new ToolError('blocked: the address contains whitespace or a control character');
    }
    const withScheme = /^[a-z][a-z0-9+.-]*:/i.test(url) ? url : `https://${url}`;
    const { protocol, hostname: host } = new URL(withScheme);
    const onAllowedHost = hosts.some((h) => host === h || host.endsWith('.' + h));
    if (!['http:', 'https:'].includes(protocol) || !onAllowedHost) {
      throw new ToolError(`blocked: ${url} is not on an allowed host`);
    }
  };
}
```